**Approvals that don't always start a turn**

Counting turns was Ilse's shortcut for counting approvals in her property-management agent. After she moved to Managed Agents with async tools, the numbers stopped matching.

With async tools, a Claude API OpenTelemetry tool span has as its parent the `anthropic.session.turn` span for the turn in which the tool runs. The script that the agent writes to call its tools has no span. What a `user.tool_confirmation` event does to the trace depends on the session thread's state:

* If the thread is `running` when it reads the confirmation, no turn span starts. The tool use and its confirmation can then be in one turn span.
* If the confirmation takes an idle thread to `running`, it starts a turn span, even when other calls still wait on the application.

Turn spans are therefore not a count of Ilse's approvals.